An IT administrator rolling out Claude Code deploys several HTTP hooks for the whole organization, while individual projects define HTTP hooks of their own. He wants a URL limit on both groups and is unsure which file should hold it.

Placement of `allowedHttpHookUrls`, the array of URL patterns that restricts HTTP hook targets, decides what it covers. Set in managed settings, it covers the hooks his organization deploys. Set in any settings file (user, project, local or managed), it covers other hooks.

```json
{
  "allowedHttpHookUrls": ["https://hooks.example.com/*"]
}
```

He should also expect the arrays to merge across settings files. If a project file adds `http://localhost:*`, the merged list holds both patterns. Claude Code runs a covered hook only if its URL matches a pattern in that merged list. With the key unset, any URL is allowed.